**`agent_needs_input` and `agent_completed` notifications**

`agent_needs_input` and `agent_completed` are the background agent notifications that Claude Code 2.1.198 (July 1, 2026) added for sessions in `claude agents`. They were delivered by firing the `Notification` hook. A session that needed input fired it with `agent_needs_input`, and a session that finished fired it with `agent_completed`.